Given a project name and a workspace ID by her manager, a developer on a film-festival schedule assistant needs her terminal to talk to Claude on Google's cloud. She is about to try a browser sign-in.

The platform is Claude Models on Google Cloud (Anthropic managed), and `ant auth login` does not apply to it. The `ant` CLI targets it with those two values, supplied as environment variables or as flags:

```sh
export ANTHROPIC_GOOGLE_CLOUD_PROJECT=<project>
export ANTHROPIC_GOOGLE_CLOUD_WORKSPACE_ID=<workspace-id>

# or
ant --google-cloud-project <project> --google-cloud-workspace-id <workspace-id> models list
```

Other credentials can outrank these settings. `ant` checks `ANTHROPIC_API_KEY`, `ANTHROPIC_AUTH_TOKEN`, a profile named by `--profile` or `ANTHROPIC_PROFILE`, and Workload Identity Federation variables first, and the first match wins. `ant auth status` shows her which credential source did.